**Checklist: Sharing a Claude Plugin With a Colleague**

Suppose a user of Claude wants a coworker to have a plugin they built. Anthropic's changelog entry "You can now share plugins" sets out the conditions, and they can be checked in order.

1. **Is the account on a Team or Enterprise plan?** Those are the plans on which a plugin can be shared with specific people in the organization.

2. **Did the user upload or create the plugin?** Sharing applies to plugins the user uploaded or created. A plugin the user built meets this condition.

3. **Is skill sharing on?** Sharing a plugin with people follows the organization's skill sharing setting. When skill sharing is turned on, plugin sharing with people is turned on with it.

4. **Could the default be the obstacle?** Anthropic states that skill sharing is off by default for organizations with HIPAA readiness or other regulated configurations. In such an organization, plugin sharing with people is off for as long as skill sharing stays at that default.

5. **Share the plugin.** The user shares it with the chosen coworker the same way they would share a skill.

6. **Find it on the other side.** The coworker looks at the Claude Plugins page, where plugins received from colleagues are listed under "Shared with you".